**Tying every initiative to a metric**

Organizations that run on Objectives and Key Results (OKRs) can give each initiative a clear "why" linked to measurable outcomes. The method is to take the team's OKRs for the period, place beneath every Key Result the initiatives that will move its metric, and state the impact expected from each. Clear accountability between what gets built and what gets measured is the result claimed by the roadmap-update skill in Anthropic's Product Management plugin, which names this format the OKR-Aligned Roadmap.